**I manage a fleet but I'm not technical at all. If I add the MyGeotab plugin to Claude, can I just ask things in ordinary words, like whether our drivers are speeding more lately?**

That kind of question fits what the plugin's listing describes. The Claude marketplace listing for MyGeotab MCP, the plugin that brings live fleet data from MyGeotab into Claude, says it can answer fleet questions in plain language. It also names two kinds of trend that the plugin can surface: speeding and utilization. In the listing's words, you can "Surface speeding and utilization trends, answer fleet questions in plain language, and turn insight into action as part of your AI workflow."